**Events during the stream, usage afterward: one request in C#?**

*Claude API C# SDK. Need per-event handling, then stop reason and usage at the end. How?*

Collect the events while you read them. Create a `MessageContentAggregator`, the helper that gathers stream events into a final `Message`. Pass it to `.CollectAsync(...)` on the stream, iterate with `await foreach`, and ask the aggregator for the message once the loop has ended:

```csharp
var aggregator = new MessageContentAggregator();
await foreach (RawMessageStreamEvent streamEvent in client.Messages.CreateStreaming(parameters).CollectAsync(aggregator))
{
    // per-event handling
}
Message message = aggregator.Message();
```

The resulting `message` carries the content, tool inputs, stop reason and usage. `parameters` is a `MessageCreateParams`. For streams that come from `client.Beta.Messages`, the collecting type is `BetaMessageContentAggregator` instead.